"It works on my laptop" is all Tomás can say. His invoicing tool passes every local test, yet after deployment one export button does nothing visible, and there is no message on screen to explain it.

This is a production-only error: an application works in development but fails once deployed. Automated debugging with Claude addresses exactly this class of problem. The Claude with Amazon Bedrock course shows a matching case: a chatbot answered questions and generated spreadsheets with fake data during local testing, but when the same code was deployed to AWS Amplify, spreadsheet generation failed silently. The request went through, but no data appeared.

Tomás can set up a daily GitHub Action that pulls CloudWatch logs with the AWS CLI and hands them to Claude, which identifies unique errors, attempts to fix the code and opens a pull request for review.